`STATUS` and `on_status` are two small pieces of app code that can show progress during streamed tool calls with the Messages API in Python. `STATUS` is a dict that maps each tool's name to words meant for the user. `on_status` is a function you write yourself, and it displays a string as the status line, the text a user sees while waiting.

```python
STATUS = {"lookup_project_status": "Looking up project..."}
```

The pattern appeared in a September 2026 Claude Academy lesson using Claude Sonnet 5 (`claude-sonnet-5`); results may differ on newer models.